**Organization settings > Claude Ship: turning off Code Review**

**Organization settings > Claude Ship** on claude.ai is where an Owner or Claude Ship admin stops Claude Code Review. The page supports turning it off for one repository, for a whole GitHub organization, or for everything, and it also lets the admin remove a repository. One caveat applies: with a repository's **Code review** switch off, or with the switch under **Review** off, a Claude Approvals policy (a policy file in the repository) can still start billed reviews.